**Optimism about AI agents in the 2026 State of AI Agents Report**

The 2026 State of AI Agents Report is a guide published on claude.com. Its Chapter 04, "The path forward," is about driving AI agent adoption in 2026. The chapter covers how optimistic leaders are, what stands in the way of adoption, how employees' time has shifted, and what organizations plan for more complex agents. Survey results are broken out for three segments: Startups & SMBs (small and mid-sized businesses), Mid-Market, and Enterprises.

The chapter opens with sentiment. Respondents were asked how optimistic they were about the role AI agents would play at their organization in 2026. The figures describe a specific group: decision makers at director level or above who used only off-the-shelf AI agents. Within that group, 54% were very optimistic and 42% somewhat optimistic. The remaining answers (neutral, somewhat pessimistic, and "too early to say") each drew 1%.

Strength of feeling differed by segment. Among startups and SMBs, 78% were very optimistic and 22% somewhat optimistic. Enterprises split 64% and 36%. Mid-market respondents were the most reserved, with 38% very optimistic and 53% somewhat optimistic.

The report singles out enterprise confidence as a significant signal. Larger organizations, it reasons, typically move more cautiously: their evaluation cycles are longer, their governance requirements stricter, and their bars for proof of value higher. When such organizations express strong confidence, the report takes it to suggest that they are seeing results at scale and not only in pilots. It adds that enterprise adoption drives vendors to invest in security, compliance and integration capabilities, which eventually benefit organizations of all sizes.